**Q: What happens to a Claude conversation if it gets flagged for safety reasons?**

If Anthropic's safety classifiers flag a conversation from a consumer account, meaning Claude Free, Pro or Max, or Claude Code used with one of those accounts, the conversation may still be used for four purposes: improving Anthropic's internal trust and safety models, detecting harmful content, enforcing its policies, or advancing its safety research. Anthropic notes this as a caveat to the privacy protections it offers when you let your chats or coding sessions help improve Claude, which include de-linking data from your user ID, limiting access, and keeping incognito chats out of model improvement.